Because it regards generic questions as useless, the S&P Global plugin's tear-sheet skill ties each suggested talking point for a sales meeting to a specific item from Section 3, where the prospect's strategic priorities are listed. Claude writes two or three such points and phrases them as questions. They appear seventh in the skill's Sales / Business Development template, and if the page runs short of space they are removed before anything else. The template names them Conversation Starters and marks the heading "(cut first)".